**Which ARNs a Claude apps gateway Bedrock policy has to cover**

An IAM policy that lets the Claude apps gateway run inference on Amazon Bedrock has to name inference profiles as well as the foundation models beneath them. In US regions with the built-in catalog, the profile pattern is `arn:aws:bedrock:<region>:<account>:inference-profile/us.anthropic.*` and the foundation-model pattern is `arn:aws:bedrock:*::foundation-model/anthropic.*`. On each set of ARNs, the gateway's principal needs two actions: `bedrock:InvokeModel` and `bedrock:InvokeModelWithResponseStream`.